Two programs at a crop-advisory startup need to call Claude without a stored key. One is written in Python and the other in a less common language, and the lead engineer wants to know whether both can hand over their identity the same way.

With Workload Identity Federation, a workload exchanges its JWT-SVID, a short-lived token issued by Idira Secure Workload Access (SWA), for an Anthropic access token. The Anthropic SDK can receive the JWT-SVID in two ways. In the first, spiffe-helper keeps a current copy in a file and the SDK reads it. In the second, a token provider function fetches it from the SWA Agent, which keeps it in memory.

The provider depends on a third-party SPIFFE library and isn't available in every language. The Python program can use either route, and the other one can use the file if no provider is available for it.